Nothing in Wei's instructions told Claude that a report template existed. A construction site supervisor, he had built a custom skill for weekly progress reports, which is a folder with a `SKILL.md` file that Claude follows when a task matches. He had dropped one catch-all file of template and terminology into the folder and left it unmentioned.

Each supporting file should be mentioned in `SKILL.md` at the step where Claude should use it, so Claude knows when to open it. Each file should also stay focused on one thing. Wei splits his file in two, putting the template in `assets/` and the terminology in `references/`, and names each path at its step:

```markdown
1. Collect this week's notes by trade.
2. For wording, follow `references/site-terms.md`.
3. Fill in `assets/report-template.md`.
```